**Where do I clone Anthropic's commerce agent blueprint from? And do I have to port it to my stack entirely by hand?**

Clone `anthropics/commerce-agents` from GitHub (https://github.com/anthropics/commerce-agents). That repository holds Claude for commerce, the open-source blueprint for shopping and merchant agents on Claude, along with its setup instructions and safety documentation. Porting by hand isn't the only route, because the blueprint includes a Claude Code plugin that scaffolds the same design against your own systems. To see the design working first, run one of the bundled examples, which cover retail, travel, telecom, and entertainment. The whole blueprint is a reference implementation to fork and adapt, not a supported product or hosted service.